The Slack plugin links Claude Cowork directly to a Slack workspace. According to its listing in the claude.com plugin marketplace, the connection is made through the official Slack MCP server. That server is the route by which Claude Cowork reaches the workspace once the Slack plugin is in use and the workspace has been connected.